# One Change in Sequence, with the Record Kept in Jira

Anthropic's AI-native SDLC playbook (August 21, 2026) allows a legacy tool such as Jira, ServiceNow or a requirements tool to remain the authoritative record, with markdown files serving as working copies. This sequence traces a change through the Build stage under that arrangement.

**Session start.** Claude reads the record from the legacy system.

**Planning.** The engineer and Claude produce `plan.md`, the written implementation plan. The playbook's sample, for a claims status feature, uses four headings: "Files that change," "Order of work," "Risks," and "Proof." Its risk entry notes that the claims-core API rate-limits at 50 rps, so the panel must cache. Its proof entry names a test file covering the four claim states and a screenshot matching the approved mock.

**Write-back.** Within the session that produced the plan, Claude sends the outcome to the legacy system through an MCP connector.

**Implementation.** With the plan approved, Claude Code can run in auto-accept mode, applying changes without a prompt for each edit. Combined with worktrees, the playbook says, this enables parallel work for individuals and for the team.

**Review.** The engineer no longer watches each edit, and instead reviews the artifacts that a longer autonomous session leaves behind.

**Later stages.** The playbook calls auto-accept fundamental to running the SDLC autonomously and to closing the loop in Stage 6 (Maintenance).

Under the other single-source configuration, the repo is authoritative: the markdown artifacts are the record and the legacy system references files within commits. The playbook says this can be among the cleanest setups for engineering-led organizations.